**Q: Does the CoinMarketCap plugin for Claude list any tools with "skill" in the name?**

Two of them: `find_skill` and `execute_skill`. Both appear in the tool list on the CoinMarketCap plugin's page in the Claude marketplace, where `execute_skill` comes first and `find_skill` second. The entries after them carry names tied to market data and analysis, for example `get_crypto_quotes_latest`, `search_cryptos`, `trending_crypto_narratives` and `btc_deep_analysis`. The plugin, which its listing calls CoinMarketCap MCP, has the tagline "Real-time crypto market and on-chain data analysis."